# Reference: what five integrations take from Claude and where it goes

The Claude Compliance API supplies Claude Enterprise customers with conversation content (chats, uploaded files, projects), session content and activity feed events. Claude Platform customers receive activity feed events without prompts or model responses. The table compares five partner integrations by the data they cover and what they do with it.

| Integration | Claude data covered | Destination or result |
|---|---|---|
| Global Relay | Claude Enterprise conversations, files, artifacts, projects | Compliant archive |
| Exaforce | Activity, chat and file data | Exaforce Agentic SOC Platform |
| Forever | Claude Enterprise conversations and activity logs | Forever's record of agent activity |
| Fortinet | Claude Enterprise user interactions, including prompts and uploaded files | Visibility, alerting and auditability for AI usage |
| ForceAI Security PineSMITH | Activity, users, chats, files, projects, governance events | Enterprise visibility and audit-ready compliance data |

The inputs overlap, yet the purposes differ. Global Relay's archive serves eDiscovery, supervision and retention under regulations such as SEC Rule 17a-4 and FINRA rules. Exaforce gives a security operations center (SOC) a governed view of Claude usage, where risky activity can be monitored, detected and investigated alongside broader security signals.

Forever focuses on behavior. Security teams use it to follow what Claude agents and chats do, apply their security standards and look into risky actions. Fortinet's offering is a data security posture management integration, and it looks for potential exposure of sensitive data such as PII (personally identifiable information), PHI (protected health information), CHD (cardholder data) and authentication data.